Automation that edits Claude Tag access needs a manual path through claude.ai, since not every Bundle accepts changes by API. The beta Claude Tag API, open to Claude Enterprise organizations only, can alter parts of a Bundle (a named set of access) such as its instructions, GitHub repositories and plugins. Certain Bundles are excluded, and claude.ai is the only place to edit the contents of these Bundles that the API can't change.